**Q: I keep finding MCP servers I'd like to plug into my Claude Agent SDK agent, but the setup options confuse me. How do I tell which connection method a given server needs?**

Look at what the server's own documentation hands you. MCP (Model Context Protocol) servers talk to your agent over a transport, and three cases cover the choice:

- A command to run, such as `npx @modelcontextprotocol/server-filesystem`, means the stdio transport.
- A URL means HTTP or SSE.
- Tools that you are writing yourself in code call for an SDK MCP server.

A package launched with `npx` is therefore configured as stdio, and an address like `https://api.example.com/mcp` is configured as a remote server. A URL alone doesn't settle HTTP versus SSE, so check which of the two the server says it supports.